A drop from 19.9 seconds to 10.8 seconds was measured for a job-site check in a September 2026 Claude Academy demo using Claude Sonnet 5 (`claude-sonnet-5`); newer models may produce other timings. The check needed three independent lookups: project status, site weather and permit state. The slower run made one tool call at a time, which leaves the user waiting through each call in sequence. The faster run used the Messages API's parallel tool calling, where one Claude response requests several tools and the code runs them together.